`custom_id` is the identifier on a request in Claude Message Batches that appears again on its result entry. It matters when retrying requests that ended with the stop reason `refusal`, because batch results leave out the original request. Keep the prompts yourself, keyed by that identifier, and look one up from the result `entry`, as in this Python example:

```python
prompts = {
    "question-1": "How do I prevent buffer overflows in C?",
    "question-2": "What does a firewall do?",
}
content = prompts[entry.custom_id]
```